The best round of an eval hill-climbing loop on a Claude-powered app should be the one that serves the owner's objective, which may differ from the headline metric of the report. An objective of raising `pass` while `cost_usd` holds is written as `{"target": "pass", "direction": "higher", "hold": ["cost_usd"]}`, and the target can be either a metric or a perf field. The `best` entry is selected against this object, stored as `goal` in `_state.json`.